# Briefing for sales and BD: reading an NDA triage result

The nda-review skill in Anthropic's commercial-legal plugin was built so that sales and business development staff can triage inbound NDAs before contacting legal. Several of its rules shape what a result looks like.

**A clean NDA gets a short report.** Under the skill's "Clean NDA rule", an agreement that passes every check with no flags receives an Executive Summary containing only these words: "No red flags identified. Route for signature per standard process." Claude is instructed not to write a lengthy report in that case.

**The summary holds mechanical fixes only.** Expect actions such as striking, deleting, or replacing a word or phrase. A rule called the complexity filter covers anything heavier. Where an issue calls for drafting new language, restructuring a clause or inserting substantive new provisions, Claude is told to leave the fix unattempted and write "Section [X] — route to Legal for review."

**A jurisdiction flag limits the result.** The triage relies on the governing-law and restrictive-covenant positions in `~/.claude/plugins/config/claude-for-legal/commercial-legal/CLAUDE.md`. The skill cautions that the law on non-competes, non-solicits, fee-shifting and choice of law differs materially between jurisdictions. An NDA touching a jurisdiction outside the team's configured posture should therefore carry a flag and a note that the triage may not transfer as written.

**One-way NDAs may prompt questions.** The skill's questionnaire asks whether you are the only party disclosing confidential information, whether the disclosure is limited and specific (for example, sharing your technology with a vendor who will work on it), and whether the deal relates to M&A, employment or investment. A yes to that last question ends the triage and sends the NDA to Legal, because the skill handles commercial MNDAs (mutual NDAs) only.